"Error sending code. Double check your phone number." is a message that can appear during Claude account phone verification. A user who sees it needs to try a different phone number to verify the account. The same remedy applies when no error is shown but the verification code still does not arrive by text after the number has been reentered.